A financial modeling assistant moved from Claude Haiku 4.5 to Claude Haiku 5.5 with thinking enabled. Reconciling usage, the developer finds that later turns carry more input tokens than the visible chat accounts for, and he suspects reasoning is being charged as output twice.

It isn't. On the Claude API, thinking tokens are billed as output tokens once, when they are generated. What happens next depends on the model. Claude Haiku 4.5 strips thinking blocks from previous turns, so they do not become input for later turns. Claude Haiku 5.5 keeps them by default, so they form part of later requests' input and are billed as input tokens, like the rest of the conversation history.

His cost model should charge thinking once as output, then as input on later requests that carry it. Thinking block clearing can override the keeping default.